# Deciding where to cut cost in a Claude Code GitLab job

Running Claude Code in GitLab CI/CD (beta, maintained by GitLab) incurs two separate costs. Runner time is the first: Claude executes on your GitLab runners and uses compute minutes, billed under your GitLab plan's runner billing. API usage is the second: every interaction consumes tokens according to the size of the prompt and response, and the amount shifts with task complexity and codebase size.

Take the script from the example job for Google Cloud's Agent Platform, which runs when `$CI_PIPELINE_SOURCE == "web"`:

```yaml
script:
  - /bin/gitlab-mcp-server || true
  - >
    CLOUD_ML_REGION="${CLOUD_ML_REGION:-us-east5}"
    claude
    -p "Task: ${AI_FLOW_INPUT:-'Review and update code as requested'}"
    --permission-mode acceptEdits
    --allowedTools "Bash Read Edit Write mcp__gitlab"
    --debug
```

Without `AI_FLOW_INPUT`, the prompt is the generic default, and the command sets no turn limit. Match the adjustment to what you observe:

| Observation | Adjustment |
|---|---|
| Claude takes unnecessary turns | Write specific `@claude` commands and clear issue and MR descriptions |
| Back-and-forth iterations need a cap | Pass a suitable `--max-turns` value to `claude` |
| Jobs run too long | Set GitLab's job-level `timeout` keyword |
| Many jobs run in parallel | Limit concurrency |
| Installs repeat on each run | Cache npm and package installs on runners where possible |
| `CLAUDE.md`, the project rules file Claude reads, has grown long | Trim it until it is focused and concise |

A time limit is one line in the job definition:

```yaml
timeout: 30m
```

A specific command names the fault and its location, as in `@claude fix the TypeError in the user dashboard component`.